# Sorting Claude cost reductions by what happens to the score

A lower cost figure can come with a better, equal, or worse result. Anthropic's measurements of Claude model upgrades and of effort, the parameter that controls thinking, tool calling, and self-verification, include all three cases.

**Cheaper and better.** On the Claude Managed Agents task set, Claude Haiku 5.5 at `medium` passed 93% of attempts where Claude Haiku 4.5, as served, passed 62%. Token cost per attempt fell from $0.041 USD to about $0.010 USD, and cost per passed attempt fell about 84%, from one run per model.

**Cheaper and level.** Claude Fable 5.1 matched Claude Fable 5's score, approximately, on the SWE-bench Pro subset at default effort for 43% less per solved task.

**Cheaper and somewhat worse.** Claude Fable 5.2 cost less per task than Fable 5.1 at each effort level on a research benchmark and scored lower. (On SWE-bench Pro problems, Fable 5.2 at `high` solved more and cost more per solved task.) Fable 5.2 at `low` also trailed its own `high` by 3.3 points on DeepResearch Bench II and 4.3 points on an internal defect-search benchmark.

**Cheaper or faster, and clearly worse.** Claude Opus 5.5 at `low` scored 34 points below `medium` on that defect search, for about a fifth of the cost. Its typical task took 84% less time on DRACO (13.3 points lower) and 47% less on internal physics problems (14.0 lower); HLE was milder, at 30% less time and 3.4 lower. Claude Sonnet 5.5 fell from 77.8% at its default `high` to 62.7% at `medium` on an internal agentic-coding benchmark, and lost about 7 points on the SWE-bench Pro subset for about 59% of the cost per task. On long-horizon coding, re-running failures at higher effort converts such a loss back into a saving.